**Shared state in the thread's shell**

Shared state, in a Claude Managed Agents cloud environment with async tools (beta), means the working directory and environment variables of the shell that a thread's scripts all use. Both can carry over from one call to the next, even across scripts. The shell can restart at any time, however, so scripts shouldn't rely on either one.